After a game jam, a small studio wants to tear down the playtesting bot it built on Claude Managed Agents. One developer assumes that `terraform destroy` will leave everything behind in an archive.

For most of the supporting pieces, the Anthropic Terraform provider deletes instead of archiving. A destroy does the following:

- `anthropic_beta_environment`: the environment is deleted.
- `anthropic_beta_vault` and `anthropic_beta_vault_credential`: the vault and the credential are deleted.
- `anthropic_beta_memory`: the document is deleted.
- `anthropic_skill`: the skill is deleted along with all of its versions.
- `anthropic_beta_memory_store`: the store is deleted, unless it is archived.

The studio should therefore expect every version of its playtesting skill to go, not only the latest. The `beta_` types call a beta API. Where a resource has deletion protection, which is on by default, the destroy stops with an error while protection stays on.